**Getting more than 20 plugin marketplaces**

By default, a call to `GET /v1/organizations/plugin_marketplaces` in the Claude API's Plugins API (Claude Enterprise only) returns 20 marketplaces. To fetch up to 1000 at once, or as few as 1, set the `limit` query parameter. To continue past the current batch, copy the token in the response's `next_page` field, a string or null, into the `page` query parameter of the following request; that parameter has a maximum length of 2048.

```bash
curl "https://api.anthropic.com/v1/organizations/plugin_marketplaces?limit=1000" \
    -H 'anthropic-version: 2026-10-21' \
    -H "Authorization: Bearer $ANTHROPIC_API_KEY"
```